**I raised a colleague's cap to $900 with `POST /v1/organizations/spend_limits`, yet her request for more usage still says `pending`. Bug?**

That's expected in the Claude Enterprise Spend Limits API: setting a limit directly leaves an open increase request untouched. To grant a higher limit and close the request, call `POST /v1/organizations/spend_limit_increase_requests/{id}/approve`. It writes the same per-user spend limit row as the call you made, and of the two endpoints it alone moves the request to `approved`. With the Python SDK:

```python
import anthropic

client = anthropic.Anthropic()

increase_request = client.beta.organization.spend_limits.increase_requests.approve(
    "slir_01AbCdEfGhIjKlMnOpQrSt", amount="90000"
)
print(increase_request.status)
```

The `amount` is in minor units, so `"90000"` means $900.00 for USD billing. You need an Enterprise Admin API key with `write:spend_limits`. Closing the request matters because a `pending` one blocks her from sending another.